Sales and revenue teams that want to spot buying signals, decide which ones come first and act on them can find a connector for that purpose in the Claude marketplace. It makes commercial intelligence from D&B available inside Claude itself, and its listing calls that intelligence "trusted." The connector is named D&B Hoovers.